Prototyping a fitness coaching bot, a developer figures that the server now remembers the chat, so she stores only the last response's identifier and discards the messages. She intends to add error recovery later, once she can tell which turns were saved.

That plan doesn't work with message threads (beta) on the Claude Messages API. No response says whether the API stored that turn. She finds out only when a later continue request returns a 404 with `thread_not_found`, and recovery at that point requires the full conversation, which no API can read back from a thread.

Her application has to stay the source of truth. It should keep every message, both the user's turns and Claude's replies, alongside the latest response `id`. The replay path belongs in the first version: on `thread_not_found`, send everything in a new `"thread": {"type": "create"}` request with `system` and `tools`.